**Snippet wanted: dump batch IDs to the terminal**

*Claude, Go, Message Batches. Full code to print the IDs, please, nothing left out.*

There are three steps: get an iterator, loop over it, and check its error. With `client` and `ctx` already set up, this is the complete pattern in the Claude Go SDK:

```go
iter := client.Messages.Batches.ListAutoPaging(ctx, anthropic.MessageBatchListParams{Limit: anthropic.Int(20)})
for iter.Next() {
    fmt.Println(iter.Current().ID)
}
if err := iter.Err(); err != nil {
    log.Fatal(err)
}
```

`ListAutoPaging` receives the context and an `anthropic.MessageBatchListParams`, here with `Limit` set by `anthropic.Int(20)`. Each pass of the `iter.Next()` loop exposes one message batch through `iter.Current()`, and `.ID` is the value printed. Keep the closing `iter.Err()` check, because that is where a failed listing is reported.